`inbound/[slug]/` is the per-item folder for incoming legal correspondence in the litigation-legal plugin of Anthropic's anthropics/claude-for-legal repository, where `[slug]` is the item's short folder name. It contains the original as `incoming.pdf` (or an .eml, a .docx, or a link or pointer), a `triage.md` analysis covering scope, merit, options and recommendation, and, if the company responds, a drafted `response-v1.docx`, with v2 and v3 as the draft is iterated.

```
inbound/
├── _README.md
└── [slug]/
    ├── incoming.pdf
    ├── triage.md
    └── response-v1.docx
```